# Loud, ambiguous and delayed failures in the Anthropic Terraform provider

An insufficient credential for organization resources on the Claude API shows itself in one of three ways.

**Loud.** An API key sent to the endpoints for service accounts, workspace service accounts or federation resources is clearly refused. The message points at the credential.

**Ambiguous.** A federation profile or login that lacks the `org:admin` scope receives "not found" from those same endpoints. So does a login that does hold `org:admin` when its person has stopped being an organization admin. For resources that Terraform already manages, that answer leaves their existence undecided. The provider therefore halts `terraform plan`, `terraform apply` and `terraform destroy` with an error such as "Cannot tell whether the resource exists", and it keeps the resources in state.

**Delayed.** A personal or service account key scoped to the organization is the wrong credential for changing workspace members, external keys or OpenTelemetry destinations. If the API refuses such a key during an apply that replaces a destination's credentials, the destination holds on to the previous ones. The gap in exports begins later, once your observability platform revokes those old credentials.

## One remedy

All three cases call for an `org:admin` credential on the provider block that manages the resources. That can be a federation profile with an `org:admin` rule or a login made with `--scope org:admin`, named in the block:

```hcl
provider "anthropic" {
  organization_id = "00000000-0000-0000-0000-000000000000"
  profile         = "org-admin"
}
```

To clear the "Cannot tell" error, confirm that the credential's user or service account has the admin organization role, and then run the failed command again.